*Morgan v. V2X* (D. Colo.) approved protective-order language that lets parties upload confidential information into an AI tool whose provider is contractually barred from training on, retaining, or disclosing confidential data beyond what's necessary to render the service. *Warner v. Gilbarco* (E.D. Mich.) emphasized that disclosure to an adversary can waive work-product protection, while disclosure to a third party under a duty of confidentiality typically does not. Anthropic says its commercial terms for Claude are built around this line. That is Anthropic's June 2026 perspective, not legal advice, and neither decision is appellate.